A game developer's agent was granted GitHub API access, but `git push` still fails, and a raw tunnel looks like the quick way out. NVIDIA OpenShell's policy advisor guide (v0.1.2, copied unmodified into anthropics/claude-quickstarts) addresses both points.

A failing `git` push is a separate L4 or protocol-specific path from GitHub REST API access, so the agent proposes it separately. The agent must not propose `protocol: tcp` or `tls: skip`, because those choices bypass application-authority inspection. If a task requires native TCP or a raw TLS tunnel, the agent asks an administrator to add that access explicitly. For a client that can use the explicit proxy but whose wire protocol is opaque to L7 inspection, such as `git-remote-http`, the guide says to omit `protocol` and retain default TLS handling.